Pricing, the Claude Platform page located at https://platform.claude.com/docs/en/about-claude/pricing, is the complete price list. Batch discounts are part of it, and so are prompt caching rates. A model overview such as the one for Claude Mythos 5 shows that model's own figures, $10 per million input tokens and $50 per million output tokens, and points to Pricing for the full list. Cache read rates differ by model, so no single figure covers all of them.